Before planning redline edits to a .docx file, Claude needs a readable copy of the text that still shows existing tracked insertions and deletions. Pandoc produces that copy as markdown when it runs with the `all` setting:

```bash
pandoc --track-changes=all path-to-file.docx -o current.md
```

Running this command is how the tracked changes workflow begins in the docx skill of the resume-generator demo, found in the anthropics/claude-agent-sdk-demos repository. Identifying and grouping the needed changes follows it.